**Q: I've been using zero-based indexes everywhere, so `insert_line: 0` should be fine for the memory tool's `insert` command in Claude's beta Messages API, yes?**

No. In `BetaMemoryTool20250818InsertCommand`, the type for the memory tool's `insert` command, `insert_line` has a minimum of 1, so 0 falls outside the allowed range. That field is the line number where the text should be inserted. The command has two other fields besides `command: "insert"`: `insert_text` is the text to insert at the specified line, and `path` is the path to the file where it goes. The example below uses the lowest permitted line number:

```json
{
  "command": "insert",
  "path": "notes.txt",
  "insert_line": 1,
  "insert_text": "Meeting notes"
}
```